A junior in-house lawyer has retained a law firm in the country where her company is hiring. So far she has emailed one question about contracts and plans to send others as they come up.

The international-expansion skill in Anthropic's employment-legal plugin advises a different approach. Outside counsel, marked "required — do not skip," has three jobs: research and advise on the local employment framework for this role and headcount, review or draft the local employment agreement, and flag any structural issues with the proposed arrangement.

The agenda for that engagement is the briefing request that Claude drafts in Step 4 of the skill, tailored to the intake answers about country, roles and headcount. The instruction on timing reads, "Send it at the start — do not ask piecemeal." She would send the firm the full request at the outset instead of a string of emails.